# Onboarding note for a developer joining our C# and Go services

Welcome. Our chat backends talk to the Claude Messages API through the SDK message thread helper. Message threads are in beta; the server holds the conversation briefly, and the helper sends just the new messages each turn. You need C# `Anthropic` 13.2.0 or Go `github.com/anthropics/anthropic-sdk-go/v2` v2.2.0, or later.

In the C# service, `Thread` is an extension method, so look for it in `Anthropic.Helpers.Beta`. You can't omit `Messages` from `ThreadCreateParams`, and we pass an empty list for a fresh chat:

```csharp
var thread = client.Beta.Messages.Thread(new ThreadCreateParams { ..., Messages = [] });
await thread.Send(...);
```

The Go service creates the helper with `client.Beta.Messages.NewThread(anthropic.BetaMessageThreadCreateParams{...})` and takes a turn with `thread.Send(ctx, anthropic.BetaMessageThreadSendParams{...})`.

You will also read other teams' code, and the helper behaves the same there. Java (3.2.0) starts from `client.beta().messages().thread(ThreadCreateParams.builder()...build())`, PHP (1.2.0) from `$client->beta->messages->thread(...)` and Ruby (2.2.0) from `client.beta.messages.thread(...)`. Capitalized `Send` belongs to C# and Go. Java, PHP, Python and TypeScript use `send`, and Ruby uses `send_message`.

One rule catches most newcomers. As soon as a thread has a response, the helper refuses any turn that alters `system` or `tools`. Either start a new thread from the helper's `params`, or `fork` it and `update` the fork before the fork's first turn. Both routes upload the entire conversation in a new create request. On Claude Fable 5.2, Claude Mythos 5.2, Claude Fable 5.1, Claude Mythos 5.1, Claude Opus 5.6, Claude Opus 5.5, Claude Sonnet 5.6, Claude Sonnet 5.5 and Claude Haiku 5.5, that request can return a 400 unless earlier `thinking` and `redacted_thinking` blocks are left out.